**What condition decides whether my Python code sends Claude just the new turn or the whole chat?**

With hand-managed message threads (Messages API beta `message-threads-2026-08-12`), two variables decide it. `threaded` says the conversation can still use a thread, and `previous_id` holds the latest response `id`, or `None` when there is nothing to continue. Only when both check out do you try a continue request, which carries just the new messages. Omit `system` and `tools` there, since sending either, even as `null`, returns a 400. In every other case, send the full conversation.

```python
if threaded and previous_id is not None:
    reply = client.beta.messages.create(
        model="claude-opus-5-6", max_tokens=16000, cache_control={"type": "ephemeral"},
        messages=new_messages,
        thread={"type": "continue", "previous_message_id": previous_id},
        betas=["message-threads-2026-08-12"],
    )
```